Names in an SDK or API do not always stay the same from one version to the next, so a Zoom Video SDK integration on Windows should have its names confirmed before it is released. The references to compare against are the docs or the raw docs. This caution about version drift comes from the Video SDK Windows 5-Minute Preflight Runbook, part of the partner-built Zoom plugin for Claude in Anthropic's anthropics/knowledge-work-plugins repository.